The `/agents` list is where all the review agents of the PR Review Toolkit plugin are available. They are described as working autonomously, using models suited to their complexity, and delivering detailed reports whose findings include specific file:line references. These statements appear in the notes of the plugin's pull request review command, `/pr-review-toolkit:review-pr`.